A desktop note-taking app shows "That file no longer exists" when a connected server reports a missing item. Its author, Devon, checks for error `-32002`. Against some servers the friendly message appears; against others users see a generic failure.

SEP-2164, a Model Context Protocol (MCP) proposal created 2026-01-28, explains the symptom. At that time only 5 of the 10 MCP SDKs returned the then-recommended `-32002` for a resource that was not found: C#, Rust, Java, Go and PHP. TypeScript returned `-32602`, Kotlin `-32603` and Python `0`, while Ruby and Swift left it to the server implementor. No single code reliably identified a missing resource.

SEP-2164 standardized on `-32602` (Invalid Params). Devon's client should recognize `-32602` alongside `-32002` during the transition. The SDK counts describe early 2026, and the current MCP specification is authoritative for requirements.